Volunteers maintain a bird-sighting app that calls the Claude API, and its treasurer tracks consumption by counting traces in the group's observability tool. She wonders whether that count can miss anything.

It can. OpenTelemetry spans, the records of individual steps in a trace, aren't a complete ledger of Claude API usage. They are delivered on a best-effort basis. A caller can also leave out a request's spans by turning off the sampled flag in its `traceparent` header.

For a usage record, she should turn to the Usage and Cost Analytics API, which also counts requests that have no spans, typically within 4 hours. Grouping the results by `api_key_id` shows the usage of each Developer API key. A key with usage that no volunteer can explain may have leaked.